**Q: I work in regulatory affairs. My understanding is that the research summary from the anthropics/healthcare clinical-trial-protocol skill recommends an FDA pathway as well as listing comparable trials. Correct?**

A: Correct. The summary template in Anthropic's skill calls for the top 5-10 similar trials, each with its NCT ID (the trial's identifier, such as "NCT04267848"), title, phase, status and key findings. Under FDA Regulatory Pathway it calls for a recommended pathway, such as 510(k), PMA, De Novo, IND, NDA or BLA. It also asks for the regulatory basis, which is the rationale for selecting that pathway, and the key requirements, meaning the major regulatory considerations. The skill's README warns that the tool provides preliminary protocols only and does not constitute official FDA or IRB determination or approval.